An account manager plans to forward a filtered ledger view to a client, but a long query string is hard to read, and she wants to confirm that it points at the right organization.

The tres-ledger-link skill, in the TRES Finance plugin for Claude Code, shapes its handoff around that need. It tells Claude to put the TRES Finance URL on its own line so it is easy to copy, and to state briefly which filters are encoded and which org subdomain was used. The user can then sanity-check the link before forwarding it to the customer. The subdomain comes from the `orgName` returned by the MCP `get_viewer` query and not from the user, so stating it lets her correct it if it is wrong.

The skill's example handoff begins:

> Built for org `<subdomain>`: filters are platform=ethereum, activities=SPAM, fromDate/toDate Apr 2026 (Custom date), showSpam=true.